**Failure handling: what applies when no valid verdict arrives**

Failure handling is the organization setting that takes over when an Inference hooks exchange ends in a webhook failure. Inference hooks, limited to Claude Enterprise organizations, expect the AI security server (the HTTPS service Anthropic calls) to reply with HTTP 200 and a parseable verdict. Every other reply is a webhook failure, including any non-200 status and any `action` value besides `allow` or `deny`. The setting then determines whether the request or file is blocked or proceeds without inspection. For that reason, a server must never use an error status to express a deny.